A product manager for a research assistant built on Claude Managed Agents asks her developer a question: when the agent fetches a web page, where could the link have come from, and where can they see the rule for each origin?

The developer retrieves the agent with the `anthropic_beta_agent` data source in the Anthropic Terraform provider, which is in public beta. He opens `tools.agent_toolset_20260401.configs.web_fetch.url_sources`, the object stating which sources contribute URLs that the `web_fetch` tool may fetch. It has three read-only attributes:

- `client_tool_results` covers the results of custom tools.
- `server_tool_results` covers the results of the web_search and web_fetch tools.
- `user_input` covers URLs in the text of user messages.

Each of the three is a nested object, and each is null when not set, which allows URLs from that origin.